**How report-builder opens a report**

The report-builder skill in Anthropic's Small Business plugin tells Claude to open a report with the one sentence that matters, then three headline metrics and three findings. Everything else goes in the workbook. Its bad example starts with a 40-row table and puts the summary underneath. The skill reasons that owners ask for a report because they want a decision, and that a wall of numbers hands the analysis back to them.